**Using spiffe-helper with Idira SWA for Claude API auth. Shell one-liner to read the token's claims?**

spiffe-helper keeps the current JWT-SVID from Idira Secure Workload Access (SWA) in the file named by `ANTHROPIC_IDENTITY_TOKEN_FILE`, and `jq` can decode it locally. Run this where the workload runs:

```bash
jq -rR 'split(".")[1] | gsub("-";"+") | gsub("_";"/") | @base64d | fromjson
 | {iss, sub, aud, lifetime: (.exp - .iat)}' "$ANTHROPIC_IDENTITY_TOKEN_FILE"
```

The filter takes the token's payload segment, converts base64url characters to standard base64, decodes it and parses the JSON. You get the issuer, subject, audience and lifetime in seconds, ready to compare with your Workload Identity Federation issuer and rule.